**Q: Just connected a new MCP. How do I get ip-legal to notice without sitting through the whole interview again?**

Use the `--check-integrations` flag on the cold-start-interview skill of the ip-legal plugin (anthropics/claude-for-legal):

```
/ip-legal:cold-start-interview --check-integrations
```

This re-runs the availability check for five kinds of integration: the IP management system, patent research, legal research, document storage and Slack. It then updates the `## Available integrations` section of the practice profile at `~/.claude/plugins/config/claude-for-legal/ip-legal/CLAUDE.md`. It does not re-interview you. The flag is meant for use after either connecting or disconnecting an MCP.